**`session.status_idle` is not always the cue to confirm**

`session.status_idle` tells a Claude Managed Agents (beta) client that the agent has stopped and awaits input, but it isn't a dependable trigger for tool confirmations in every session. When workflow runs are open, or when the session has async tools, a tool call can sit waiting for confirmation while the session status remains `running`. In those sessions, respond to the tool call event itself. Whenever an `agent.tool_use`, `agent.mcp_tool_use`, or `agent.custom_tool_use` event shows an `evaluated_permission` of `ask`, answer it on arrival with a `user.tool_confirmation` event.